Shopify for Claude, the name that the Shopify plugin uses in its Claude marketplace listing, is described there as making starting, running and growing an online store "as easy as having a conversation." This is the listing's own claim about the plugin. It covers three stages of an online store's life: the start, ongoing operation and growth.